**Q: I've reviewed plenty of AI-generated security reports that grade their own homework. What stops the Claude Security plugin for Claude Code from overstating a finding or its own rigor?**

Three limits apply. First, a finding cannot claim more confidence than its verification earned; verification is the stage where independent verifiers try to disprove each candidate. Second, once two of the verifiers who confirmed a finding have rated it, the finding cannot claim a higher severity than they support. Third, the record of how thoroughly a run was verified is computed in code rather than asserted by the model that produced the findings. Because of that last point, the report's own account of its rigor is one you can check.